**Annotated trace: reading a gardening article and returning to the index**

Below is an illustrative run with `claude-sonnet-5-5` and the browser use tool, which a Messages API request declares as `browser_toolset_20260801`. The application's executor performs each call in its own browser.

**Call 1: `navigate`**

```json
{ "url": "example.com/garden" }
```

No scheme is given, so the executor assumes `https://`. It loads only `http` and `https` URLs and returns an error result for any other scheme. The reply is a brief text acknowledgment, with a `browser_state` block because the tab's URL changed. A changed title would trigger the block too.

**Call 2: `find`**

```json
{ "query": "link to the article about pruning roses" }
```

`find` locates elements from a natural-language description and tags them with references like `[ref_2]`. For the structure of the index page, `read_page` would return the accessibility tree as text with the same tags.

**Call 3: `left_click`** on the returned reference opens the article.

**Call 4: `get_page_text`**

```json
{}
```

This member suits articles, documentation, and other text-heavy pages. It returns visible text as plain text and prioritizes the main article content, without the reference-tagged tree. The empty input is valid because `get_page_text`, `screenshot`, `read_console`, and `read_network` take only an optional `tab_id`, which defaults to the active tab. Two other observing members add one value: `query` for `find` and `region` for `zoom`. The console and network members are disabled by default. Everything the page returns is untrusted input.

**Call 5: `navigate`**

```json
{ "url": "back" }
```

History has no members of its own. `"back"`, `"forward"`, and `"reload"` all travel in the `url` input.